"It came back too soon" is the bug report that a transit-planning consultancy's developer files after a route study, limited to 30 minutes of server time, returns ahead of that mark with unfinished text and a 200 status.

This is expected when Resumable Messages (beta, header `resumption-2026-10-08`) is enabled. The server timeout is how long the Claude API works on one request. On reaching it, the request ends in a 200 response with `stop_reason: "server_timeout"`, and that response sometimes arrives earlier than the configured value. The developer should check for a resumption token, the value that lets a later request continue the turn. If one is present, the study resumes by the same steps as a `max_tokens` stop.

A `timeout_error` response remains possible in just two cases: the request has no new output, or the API can't stop it cleanly.